**itinovo CRM plugin: quotes, suppliers, groups and templates**

The itinovo CRM plugin in the Claude marketplace works with itinovo, a CRM for travel agencies, tour operators and DMCs. According to its listing, a user talking to Claude can turn a client's request into a draft quote, follow up the quotes waiting for an answer, load suppliers' price lists and confirmations, set up groups and events, and turn old offers into templates.